A Claude Managed Agents (beta) client that matches each evaluation's end event to its start event by ID can run into an empty key. This happens when an outcome, the rubric-graded task, is interrupted before the grader has begun: a `span.outcome_evaluation_end` event is still emitted, but an empty string stands where the event ID would be. The field to test before any lookup is `outcome_evaluation_start_id`.